Omar's custom status line in Claude Code shows garbled text. He opened the debug log file hoping to see exactly what his command printed, but the full output isn't in there.

The amount of detail in that file is governed by `CLAUDE_CODE_DEBUG_LOG_LEVEL`, the minimum level Claude Code writes to it. The accepted values are `verbose`, `debug`, `info`, `warn`, and `error`, with `debug` as the default. High-volume diagnostics, such as the full output of a status line command, appear at `verbose`.

```bash
export CLAUDE_CODE_DEBUG_LOG_LEVEL="verbose"
claude --debug
```

The `--debug` flag there turns on debug mode. When Omar later hunts for a failure and finds the log too noisy, he can raise the level to `error`.